**Paging through a Plugin's versions**

When a Plugin has more versions than one page holds, the caller continues by copying a token from one response into the following request. The token arrives in `next_page` (a string or null) and goes out as the optional query parameter `page`, up to 2048 in length. The versions themselves arrive in `data` as `BetaPluginVersion` objects. This is how pagination works on List Plugin Versions, `GET /v1/organizations/plugins/{plugin_id}/versions`, in Anthropic's Plugins API for Claude Enterprise organizations.